Most of the trades a DAO's bookkeeper records end in a single token arriving, sometimes paid for with one asset and sometimes with several. She wants to predict what value that incoming token will carry after repricing.

When a swap has a single inflow, `tres-asc845-swap-reprice-skill` in the TRES Finance plugin for Claude Code sets the new fiat value directly. With one outflow and one inflow:

```
inflow.newFiatValue = outflow.fiatValue
```

With many outflows and one inflow:

```
inflow.newFiatValue = sum(outflow.fiatValue for each outflow)
```

An outflow is an asset surrendered and an inflow is an asset received. Under the skill's reading of ASC 845 (Nonmonetary Transactions), the value given up in a simultaneous swap is the best evidence of the value received, so the lone inflow takes on the whole outflow amount and the clearing account nets to zero.